A platform engineer at an insurance software company builds Claude add-ons for her colleagues. She wants one Rust command-line tool that can register a new add-on with the organization, look one up, and change it later.

Organization plugins in the Anthropic Rust SDK fit this job. The resource is `client.organization().plugins()`, and three of its methods match her three commands:

- `create(PluginCreateParams)` sends `POST /v1/organizations/plugins` to create a plugin.
- `retrieve(PluginRetrieveParams)` sends `GET /v1/organizations/plugins/{plugin_id}` to fetch one plugin.
- `update(PluginUpdateParams)` sends `POST /v1/organizations/plugins/{plugin_id}` to change it.

Awaiting any of the three returns a `Plugin`, so a single print routine in her tool can handle all three results. Both `create` and `update` use `POST`. The difference is the path: `update` includes `{plugin_id}` and `create` does not.